Halting one agent without ending the rest of a workflow became possible with version 2.1.333 of Claude Code. In that release, Anthropic's changelog records "the ability for Claude to stop one running agent of a workflow while the others continue." The stop applies to a single running agent, and its sibling agents in the workflow are left to proceed.